**MCP Tunnels in the Anthropic TypeScript SDK**

MCP Tunnels, where MCP stands for Model Context Protocol, became supported in the Anthropic TypeScript SDK in version 0.112.0, released on 2026-07-16. No other feature was listed for that version. A later release, 0.130.0 on 2026-09-30, described MCP tunnels as a beta and added a read-only `transport` object to Tunnel.